**A rate-limit message on the very first Claude Tag request**

Having just set up Claude in his company's Slack, an IT administrator named Oleg runs a test. The first task ever sent comes back with "I hit API rate limits". He starts combing through his settings for a mistake, since nobody has used anything yet.

The message doesn't mean anything is misconfigured. In Claude Tag, the Claude app for Slack, API rate limits concern momentary request rate, not accumulated usage. A single task makes many API requests in short bursts, so the message can appear on an organization's very first request.

It also isn't the channel spend limit. A message that mentions a spend limit describes a different problem. For the rate-limit message, Oleg can wait for the automatic retry, or wait a moment and mention `@Claude` in the same thread, and Claude continues where it stopped.